Routine bug fixes, dependency updates, API client generation, code refactoring, documentation updates, test suite creation and boilerplate code generation are repetitive jobs that take up developer time. Anthropic names them as examples of workflows that Claude Code can automate. To find which ones matter in a given organization, the rollout's pilot group should ask technical leads, DevOps engineers and development teams about their pain points. This assignment comes from Anthropic's guide "Scaling agentic coding across your organization."